Half-remembered strings cause trouble in a pair-programming session at a concert-ticketing company. The two developers are wiring up an agent that will build seating charts in a hosted Linux container, and each recalls a different spelling and date for the opt-in value their requests need.

They are using cloud environments in the Claude Managed Agents API. An environment is the sandbox configuration an agent runs in; you create it once and reference its ID when starting each session. The feature is in beta, and the required beta header value is exactly:

```
managed-agents-2026-04-01
```

The value is the words `managed-agents` followed by the date `2026-04-01`, joined with hyphens. It is the only beta header listed as required for cloud environments. The beta status holds on every model and on the Claude API, Claude Platform on AWS, and Claude Models on Google Cloud (Anthropic managed).